`sessions.create`, `sessions.get`, `sessions.list`, `sessions.update`, `sessions.archive` and `sessions.delete` are the six Google Cloud IAM permissions for sessions on Claude Models on Google Cloud (Anthropic managed). Three have one route each: `sessions.create` authorizes `POST /v1/sessions`, `sessions.list` authorizes `GET /v1/sessions`, and `sessions.delete` authorizes `DELETE /v1/sessions/{session_id}`. The other three, `sessions.get`, `sessions.update` and `sessions.archive`, span several routes and between them cover a session's events, resources and threads.